Deployment type decides whether a Microsoft Foundry customer can use Skills with Claude. Only deployments of the Hosted on Anthropic kind support them. Where that condition is met, any model works, and the Messages API is the interface that provides access. This is the Foundry availability rule for Agent Skills, the reusable, filesystem-based resources that give Claude domain-specific workflows and context.